Learning who last changed a memory in a Claude API memory store (beta) takes two steps: read the memory's `memory_version_id`, which names the version holding the current content, then read `created_by` on that memory version. The time of the change is on the memory object itself, as is the time of creation. These RFC 3339 date-time values are `updated_at` and `created_at`.